An upgrade checklist for a wind farm inspection report generator has one line: change the agent's model to Claude Fable 5.2. The agent also asks `claude-opus-5-6` for guidance during its turns, and nobody has listed that second model as something to touch.

It needs its own line. In Claude Managed Agents (beta), the second model is the advisor, and an agent on Claude Fable 5.2 or Claude Mythos 5.2 accepts only `claude-fable-5-2` or `claude-mythos-5-2` in that role. Pairings are validated at agent save, and an invalid one returns a 400. An update that leaves `advisor` out keeps the existing advisor, so the move has to set the advisor's `model` explicitly:

```json
"multiagent": {
  "type": "multiagent_20261001",
  "advisor": {"type": "enabled", "model": "claude-fable-5-2"}
}
```

`claude-mythos-5-2` is the only other accepted value. The same step applies when the agent moves to Claude Mythos 5.2.